A ticketing company's workspace-creation script has always sent a key starting `sk-ant-admin`. One business unit now reaches Claude through AWS and another through Google Cloud, and the developer assumes the same key and address will serve both.

Two things change on those platforms. On Claude Platform on AWS and on Claude Models on Google Cloud (Anthropic managed), Admin API requests go to the **platform's base URL**, and they carry the **platform's credentials** instead of the standard Admin API ones (a Console Admin API key, an `org:admin` access token, or an organization-scoped personal or service account key). On Google Cloud, the address to use is the organization-level base URL.

Each platform also exposes only some Admin API endpoints. The script's target, `/v1/organizations/workspaces`, is on both lists, with create, get, list, update and archive.